**Q: I tried talking to Claude hands-free in a café and it was a mess. Does the place I'm in really matter that much?**

It does. Hands-free mode, the default way to use Claude's voice mode, listens continuously and replies when you pause naturally. It performs best when yours is the only voice Claude can detect, so a quiet space is the right place to start.

For a café, a crowded room, or anywhere noisy, change over to push-to-talk mode. There you hold a button while you speak and let go when you've finished, which puts you in charge of when Claude is listening. That control makes push-to-talk more reliable when other people are talking nearby.